**Ten delegated permissions for standard read access**

Mail is covered by `Mail.Read` and `Mail.Read.Shared`, calendars by `Calendars.Read` and `Calendars.Read.Shared`, and files and sites by `Files.Read.All` and `Sites.Read.All`. The set is completed by `Chat.Read`, `OnlineMeetings.Read`, `User.Read`, and `offline_access`. An administrator adds them to an Entra app as delegated Microsoft Graph permissions and grants admin consent for the organization. Together they are the default scopes requested by the local Microsoft 365 connector in Claude Desktop on 3P.